# Claude Desktop on the Claude API under a managed profile

Claude Desktop on 3P can send inference directly to Anthropic's Claude API when `inferenceProvider` is `anthropic`. An administrator usually delivers that choice in a managed profile: an MDM profile, a registry policy, or the root-owned configuration file on Linux.

**Earlier sign-ins.** An unconfigured device with Claude Desktop 3.1623.1 or later lets a user set up the Claude API alone, on the **Use your Claude API account** screen. Once a profile manages the configuration, the app ignores whatever configuration that earlier sign-in saved.

The profile may still lead users to Claude Console. If it selects the Claude API and supplies neither a static key nor a credential helper, users sign in with Claude Console, and each one selects the Console organization that their usage is billed to. Someone who had already signed in with Claude Console keeps that sign-in, along with the organization they chose, until the app next asks them to sign in.

**Review in Manual mode.** From Claude Desktop 19.28495.1, a session in the Claude tab in **Manual** mode asks the Claude API to review Claude's shell commands and the sub-agents that Claude starts. The review happens even where `autoModeEnabled`, the **Allow Auto mode** setting, is `false`. It covers a scheduled task's runs and any chat where advanced file analysis is on.

Every request from such a session describes the session, with details such as folder paths and a user name. A flagged command doesn't run, and no one gets an approval prompt for it. Claude Desktop has no setting that turns the review off.